A statistician supporting a trial across twenty hospitals suspects that one of them is entering blood pressure readings that look too uniform. Nobody is due to visit for months, and he wants the protocol to provide for catching such things from afar.

Central monitoring is the mechanism. The clinical-trial-protocol skill, published in Anthropic's anthropics/life-sciences GitHub repository, describes it in the guidance for protocol Section 10.7. It is remote, real-time review of data in the electronic case report form (eCRF), looking at quality, consistency and patterns. Statistical methods are used to detect outliers, unusual patterns and potential fraud. The review is risk-based, meaning that it focuses on key data points.

The skill's monitoring plan allows on-site and/or central monitoring, so the statistician can ask for central monitoring to be written in alongside visits. Suspiciously uniform readings are the kind of unusual pattern those statistical methods look for.